**Do I have to resend the whole `multiagent` block to change one setting?**

*I assumed `agents.update()` overwrites nested objects, so I've been fetching the block, editing it and sending everything back.*

That usually isn't needed in Claude Managed Agents (beta). `multiagent_20261001` is the `multiagent` block type that carries dynamic workflows. When the agent already has that type and your `agents.update()` sends it again, the update is merged into the stored block level by level. Any key you omit keeps its stored value, and every object you do send needs its `type`. This fragment of an update body sends only `workflows` and leaves the block's other members as stored:

```json
{
  "multiagent": {
    "type": "multiagent_20261001",
    "workflows": {"type": "disabled"}
  }
}
```

Both objects carry a `type`, as required. The merge holds only when the stored type is already `multiagent_20261001`.